`artifactsConnectorsEnabled` ("Allow artifact connectors") is a boolean managed-configuration key in Claude Desktop on 3P (third-party mode), available since version 19.9903.0. It lets artifacts call users' connectors. When it is off, an artifact still opens, and those connector calls fail. On a device, the key covers every live artifact, meaning every interactive page that Claude has saved there. To stop live artifacts altogether, use `liveArtifactsEnabled`.